# Self-hosted Claude Managed Agents on one machine

Self-hosted Claude Managed Agents can run on a single computer under Docker Compose. This arrangement, called the Compose stack, has three parts:

- **The server**, which your applications and the `ant` CLI call.
- **A PostgreSQL database** that belongs to the server.
- **A set of workers.** They run every session in a separate sandbox container, so each session gets a container of its own.

Those sandbox containers live on the Docker host itself. When an agent makes a tool call, the tool executes in a container on the same machine that runs the stack. For that reason, the stack belongs on a computer that stores nothing you need to protect.

The Compose stack is a development tool. It lets you start the server, chat with an agent from a terminal, and confirm that the agent's tool calls ran in a sandbox container. It isn't meant to carry production traffic. For production, Anthropic recommends Kubernetes, using the two Helm charts that belong to the release.

## Getting the software

The software comes as a release archive, and access to it is by request. Your Anthropic account team handles requests both for self-hosted Claude Managed Agents and for the archive download. If your Claude Console organization already has access, sign in to the Claude Console at https://platform.claude.com and switch to that organization.

If a coding agent such as Claude Code performs the setup for you, download the archive yourself first and tell the agent where it is. Only you can download it.